**`CLAUDE_ENABLE_STREAM_WATCHDOG` and `CLAUDE_ENABLE_BYTE_WATCHDOG` in Claude Code**

These two environment variables force Claude Code's streaming watchdogs on with `1` or off with `0`. The first controls the event-level watchdog, which aborts a model response when no events parse. The second controls the byte-level watchdog, which aborts when no bytes arrive on the wire. Neither variable adds a watchdog to a connection type that the watchdog doesn't already cover. Setting the byte variable to `0` also disables the first-byte deadline, the timer that aborts when no response headers arrive.

```bash
export CLAUDE_ENABLE_STREAM_WATCHDOG=1
export CLAUDE_ENABLE_BYTE_WATCHDOG=0
```